To create background contrast across a presentation, a deck can open and close on dark slides, using them for the title and the conclusion, while keeping the content slides light. This arrangement is called the "sandwich" structure. A deck that aims for a premium feel can instead stay dark from start to finish. Both options are design ideas that the pptx skill in Anthropic's anthropics/skills GitHub repository gives Claude to consider before starting a PowerPoint deck.